# Code review: a cleanup script that deletes memories on Amazon Bedrock

A teammate submitted this bash script, which calls the beta Delete a Memory endpoint of the Claude API on Amazon Bedrock. It should remove a memory only if the content is unchanged since an earlier step saved the memory's content hash, `content_sha256`, in `$SEEN_SHA256`.

```bash
curl https://bedrock.$AWS_REGION.amazonaws.com/anthropic/v1/memory_stores/$MEMORY_ID/memories/$MEMORY_STORE_ID \
    -X DELETE \
    -H 'anthropic-version: 2026-10-21' \
    -H 'anthropic-beta: managed-agents-2026-04-01' \
    --aws-sigv4 "aws:amz:$AWS_REGION:bedrock" \
    --user "$AWS_ACCESS_KEY_ID:$AWS_SECRET_ACCESS_KEY" \
    -H "x-amz-security-token: $AWS_SESSION_TOKEN"
```

**Blocking: the IDs are swapped.** The segment after `memory_stores/` is `memory_store_id`, the string ID of the store holding the memory (`memstore_...`). The segment after `memories/` is `memory_id`, the string ID of the memory being deleted (`mem_...`).

**Blocking: the hash is never sent.** A request with no `expected_content_sha256` query parameter deletes unconditionally, which defeats the script's purpose. Adding it restricts the delete to the case where the memory's current `content_sha256` equals the value supplied. Confirm that `$SEEN_SHA256` holds 64 lowercase hexadecimal characters.

**Fine as written: host and authentication.** The regional host `bedrock.$AWS_REGION.amazonaws.com` is right, and so is the AWS SigV4 signing through `--aws-sigv4`, `--user` and the `x-amz-security-token` header.

**Fine as written: Anthropic headers.** `anthropic-version` (a string) and `anthropic-beta` (an array of AnthropicBeta values) are both optional here, and the script can keep `2026-10-21` and `managed-agents-2026-04-01`.

The corrected version:

```bash
curl "https://bedrock.$AWS_REGION.amazonaws.com/anthropic/v1/memory_stores/$MEMORY_STORE_ID/memories/$MEMORY_ID?expected_content_sha256=$SEEN_SHA256" \
    -X DELETE \
    -H 'anthropic-version: 2026-10-21' \
    -H 'anthropic-beta: managed-agents-2026-04-01' \
    --aws-sigv4 "aws:amz:$AWS_REGION:bedrock" \
    --user "$AWS_ACCESS_KEY_ID:$AWS_SECRET_ACCESS_KEY" \
    -H "x-amz-security-token: $AWS_SESSION_TOKEN"
```